**Q: Can I reuse my x64 list of Visual C++ runtime DLLs, unchanged, for the 32-bit build of a Zoom Meeting SDK Windows app?**

Not unchanged, because the two lists differ by two files. In the deployment guide of the Zoom plugin from Anthropic's knowledge-work-plugins repository, the x86 (32-bit) list omits `vcruntime140_1.dll`, which x64 includes, and adds `API-MS-Win-core-xstate-l2-1-0.dll`, which x64 lacks. Everything else matches, including `concrt140.dll`, `msvcp140.dll`, `vccorlib140.dll`, `vcruntime140.dll`, `ucrtbase.dll` and the `api-ms-win-crt-*` files. The destination changes too: on x86 the DLLs are copied to both `bin` and `bin/aomhost`, while on x64 the `bin/aomhost` directory is removed.